**The `bedrock` package of `anthropic-sdk-go`**

`github.com/anthropics/anthropic-sdk-go/bedrock` connects the Go SDK to Claude on Amazon Bedrock (`bedrock-runtime`). Its `WithLoadDefaultConfig` option is passed to `anthropic.NewClient` and uses the default AWS credential provider chain. The `us.` prefix on `Model` selects the US regional endpoint (CRIS):

```go
import (
	"context"

	"github.com/anthropics/anthropic-sdk-go"
	"github.com/anthropics/anthropic-sdk-go/bedrock"
)
// ...
	client := anthropic.NewClient(
		bedrock.WithLoadDefaultConfig(context.Background()),
	)

	message, _ := client.Messages.New(context.Background(), anthropic.MessageNewParams{
		Model:     "us.anthropic.claude-opus-4-6-v1",
		MaxTokens: 256,
		Messages: []anthropic.MessageParam{
			anthropic.NewUserMessage(anthropic.NewTextBlock("Hello, world")),
		},
	})
```

The latest SDK sends API version `2026-10-21` by default. On Bedrock, models numbered 4.6 or lower don't support it and can return a 400 error, so pin an earlier SDK version.